# How to assemble the time configuration report in Claude for Manufacturing

These steps follow the instructions that the `onboarding` skill of Anthropic's Claude for Manufacturing plugin gives Claude for its time configuration report.

**1. Cover the three parts.** The report states the declared time zone of each data source, the shift and day boundary rules, and the result of the offset self-check. That check compares a shared event across sources to look for clock skew. A result of zero is still reported.

**2. Give every source its own row.** In the Source clocks table, each row has its own timezone and zone-aware flag. Every export file gets a row: production and downtime from the manufacturing execution system (MES), historian, quality and planning. So does every live connector, such as the ERP or a connector to the maintenance system (CMMS). The template is in `reference/config-profile.md`. Sources are never merged into a shared "date-only" row, because a source with no row of its own is one whose clock nobody checked.

**3. Mark what the user does not know.** Unknown answers are very common for time config, as they are for rates and machining data. Record a marked placeholder with its assumption, add it to the gaps list and continue. A placeholder clock is never treated as verified: a skill correlating across it refuses and reports the alignment gap.

**4. Report a skew without overriding.** If the self-check finds a skew and the user insists the config is right, report the skew and do not override. Real clock drift is a finding worth surfacing to the plant's IT.

**5. Flag an untestable offset.** Where no shared event exists to test against, record the config as declared but unverified and put it on the gaps list.